Can an LLM that has no other context, and access to nothing except the MCP server, answer realistic and difficult questions? That is the test of server quality, and it turns on how well the tool implementations support the LLM through their input/output schemas, docstrings or descriptions, and functionality. How well or comprehensively the tools are implemented is explicitly rejected as the measure. This position comes from the "Purpose of Evaluations" part of the MCP Server Evaluation Guide in the mcp-builder skill of Anthropic's anthropics/skills repository.